With a large document collection, a retrieval-augmented generation (RAG) system can settle two questions in order: which document is relevant, and what kind of lookup suits the request. The Claude Cookbook's LlamaIndex notebook on multi-document agents (Python, March 2, 2024, configured with Claude Opus 5.5) splits the work that way. Picking the document falls to a top-level query engine, which selects a single per-city agent. Picking the lookup falls to that agent, a `ReActAgent` that holds two tools named `vector_tool` and `summary_tool`.

```python
agent = ReActAgent.from_tools(
    query_engine_tools,
    llm=llm,
    verbose=True,
)
agents[wiki_title] = agent
```